# How to Structure a Zoom Contact Center Integration in Five Steps

Support and engagement workflows built on Zoom Contact Center, whether for app, web or mobile surfaces, are the subject of the Contact Center Integration guide in the Zoom plugin. That plugin is partner-built and is published in the GitHub repository anthropics/knowledge-work-plugins. The guide lays out a core architecture of five steps, in this order.

1. **Initialize context and identity.** This comes first, ahead of starting any channel.
2. **Start the channel service.** The services the guide names at this step are chat, video, ZVA and scheduled callback.
3. **Handle engagement events and context switches.** The integration responds to events about the engagement and to changes of context.
4. **Persist engagement-scoped workflow state.** Workflow state is saved with the engagement as its scope.
5. **End and clean up channel services.** The sequence closes by shutting down what step 2 started.

## Applying the steps in the Zoom client

For a Contact Center app that runs in the Zoom client, the guide's advice lines up with steps 3 and 4. Such an app uses engagement APIs and events, which is the material that step 3 handles. It also keeps its state by `engagementId`, the identifier of an engagement, which fits the engagement-scoped persistence that step 4 calls for.